**Worked example: which Claude Enterprise spend limit applies?**

Claude Enterprise admins can limit spend for the organization, for a group (using role-based access controls) and for a single user, and can optionally give a group a pooled budget, meaning one shared monthly amount. This example uses no pooled budgets, and its dollar amounts are illustrative.

An admin sets a group spend limit of $300 on Engineering and $100 on Product. A group spend limit is a per-user monthly limit that each member inherits, so every engineer may spend $300 without the admin editing any account. This is the most scalable method for mid-to-large organizations and the place to start.

- **Ana** is in Engineering with an individual limit of $150. Her limit is $150. Individual limits always override group limits, even when they are lower.
- **Ben**, a non-technical PM in Product, needs Claude Code for one project. The admin gives him an individual limit of $400, which replaces the group's $100. User-level overrides are meant for outliers like him.
- **Chen** belongs to both groups and has no individual limit. The Multi-group spend limit setting under Spending defaults decides whether the higher or the lower limit applies. The seat-type default limit takes part in that comparison too.
- **Dara** has no limit anywhere, neither her own nor on her groups. Her spend isn't capped.

An org-wide limit remains the hard ceiling over all users and surfaces. Reaching it affects everyone at the same moment, so most admins get better outcomes with less operational risk from group and user limits.